A helpdesk product stores only an ID string for each attachment it uploaded for Claude. Support agents now want the ticket view to show what the attachment was called and whether it is a picture or a PDF. The Claude Files API can answer both questions from the ID. In the Anthropic Python SDK, `client.files.retrieve_metadata(file_id)` returns an object describing the stored file, with fields such as `filename` and `mime_type` (the content type).

```python
import anthropic

client = anthropic.Anthropic()

file_info = client.files.retrieve_metadata("file_011CNha8iCJcU1wXNR6q4V8w")
print(f"Filename: {file_info.filename}")
print(f"MIME type: {file_info.mime_type}")
```

The ticket view can display `file_info.filename` and choose an icon from `file_info.mime_type`. This call needs SDK 0.124.0 or later and no beta header, because the Files API is out of beta. Amazon Bedrock and Google Vertex AI do not support it.